Ninety days of fixed chat retention is not reported as a bare number in an organization's enforced settings. Anthropic's Compliance API expresses it as an object keyed by `chat`:

```json
{"chat": {"type": "fixed", "timescale": "day", "duration": 90}}
```

Content redaction is simpler and arrives as a `boolean` row named `content_redaction_enabled`. The retention object is the `value` of a `data_retention` row, which the effective organization settings response names `data_retention_periods`.